Claude Models on Google Cloud (Anthropic managed) offers six compliance and data handling options:

- The Compliance API setting, in the Claude Console
- The Activity Feed, through the API
- The Safety Cases API, which is in beta
- Customer-managed encryption keys (CMEK), using Google Cloud KMS keys
- Zero data retention (ZDR), provided on request
- HIPAA readiness

These options belong to the offering in which Anthropic runs the Claude API and Google Cloud handles access and billing.